# Questions rightsholders ask after reporting a Claude user to Anthropic

These answers are for copyright owners, and people acting for them, who have sent Anthropic a notice alleging that someone using Claude infringed their work.

**Will I hear that my notice arrived?**
Where possible, yes. Anthropic confirms receipt of a copyright notice when it can.

**Will I learn the outcome?**
Under the same "where possible" condition, Anthropic reviews the notice and tells the person who filed it what was decided.

**Does the reported user find out who complained?**
They may. If Anthropic acts on your report, it can pass on to the affected user the rightsholder's name and the work you identified. A user whom Anthropic can identify is also told that action was taken and why.

**I disagree with the decision. Where do I go next?**
Start with the decision notice, the message in which Anthropic told you the result. The review options available to a filer are explained there.

**My concern falls under the EU AI Act Code of Practice. Is there a place for that?**
There is. Rightsholders with concerns under the EU AI Act Code of Practice are directed to Anthropic's Code of Practice complaints form. To find it, go to Anthropic's EU point of contact page.